An observatory's outreach developer generates sky-tour scripts with Claude through Amazon's cloud. She needs her terminal commands sent to a different address, so she edits the host override she has always used, and nothing about the requests changes.

The usual override is the wrong one for this platform. When Anthropic's `ant` CLI (1.42.0 or later) runs against Claude Platform on AWS, commands go to the AWS gateway, and neither `ANTHROPIC_BASE_URL` nor `--base-url` is used. The gateway URL has a separate override, available as the variable `ANTHROPIC_AWS_BASE_URL` or the flag `--aws-base-url`:

```sh
export AWS_REGION="<region>"
export ANTHROPIC_AWS_WORKSPACE_ID="<workspace-id>"
export ANTHROPIC_AWS_BASE_URL="<gateway-url>"
ant models list
```

She can confirm with `ant auth status` that AWS is the active credential. The `ant beta:worker` command doesn't read the AWS settings.